**Conflicts involving the proxy-authorization flags**

`--proxy-authorization-command` and `--proxy-authorization-file` (Claude Code v2.1.238 or later) supply the `Proxy-Authorization` header for an egress proxy, and the Claude Code self-hosted runner accepts only one of them. With both set, it refuses to start, and one flag combined with the other flag's environment variable counts as both. Either flag alongside `--nested-model-access` is refused as well; remove the proxy-authorization flag or turn off `--nested-model-access`. The check happens before the runner contacts the proxy or the control plane. Self-hosted environments are in public beta on Team and Enterprise plans.